Some interfaces built on Claude Sonnet 5.6 need to show what an agent is doing between tool calls without also showing reasoning summaries. The Messages API can return just a summary of every progress update for this purpose. Two things go in the request. The first is the beta header `thinking-display-updates-2026-08-18`, which is required. The second is the thinking configuration's `display` field, set to `"updates"`.